# Code review: a shell call to the Compliance API's Download artifact content endpoint

A teammate submitted this line for fetching an artifact version's content from the Claude API's Compliance API:

```bash
curl https://api.anthropic.com/v1/compliance/apps/artifacts/$ARTIFACT_ID \
    -H "Authorization: Bearer $ANTHROPIC_COMPLIANCE_API_KEY"
```

**The path stops one segment early.** Download artifact content is defined as `GET /v1/compliance/apps/artifacts/{artifact_version_id}/content`. The submitted URL drops the trailing `/content`, so it doesn't match that route. Please add it.

**The variable name hides what the endpoint expects.** This route has a single path parameter, the string `artifact_version_id`, and it selects one particular version of an artifact. Calling the variable `ARTIFACT_ID` invites someone to pass a different kind of identifier. Rename it to `ARTIFACT_VERSION_ID`. A valid value is a tagged ID, one whose prefix labels the object type, in the style of `claude_artifact_version_abc123`.

**A header is missing.** The endpoint lists `anthropic-version` and `x-api-key`, both strings. Only `x-api-key` is marked optional, so omitting that one is consistent with the definition. The `anthropic-version` header has no such marking and should be sent.

With those three changes, the call becomes:

```bash
curl https://api.anthropic.com/v1/compliance/apps/artifacts/$ARTIFACT_VERSION_ID/content \
    -H 'anthropic-version: 2026-10-21' \
    -H "Authorization: Bearer $ANTHROPIC_COMPLIANCE_API_KEY"
```

No `-X` flag is needed, because curl issues a GET by default for a command like this one and the endpoint's method is GET.